**Getting one usage row per Linked billing customer**

A per-customer usage table for a Linked billing app (Claude Platform OAuth, beta) needs a single row for each user profile. Idle customers will be absent from it, because profiles without usage in the time range get no row. To produce the table, call either the cost endpoint or the usage endpoint of the Usage and Cost Analytics API, omit `time_bucket_width`, and group by nothing except `user_profile_id`.